While debugging startup on a Vertex-backed Claude Code install, a platform engineer spots a request to downloads.claude.ai in the proxy log. He had expected traffic only to his cloud provider, so he wants to know what the request is and how to run a test without it.

Claude Code 2.1.311 (October 26, 2026) changed Claude Code on Bedrock, Mantle, Vertex and Foundry to load model settings from a signed file hosted on downloads.claude.ai. His Vertex setup is one of those four platforms, which accounts for the log entry. Setting `CLAUDE_CODE_MODEL_CATALOG=off` turns this loading off:

```bash
CLAUDE_CODE_MODEL_CATALOG=off claude
```

The same variable applies for teammates who reach Claude through Bedrock, Mantle or Foundry. He runs his test once with the variable and once without it.